Access to the Claude Tag API comes with two conditions, because the API is in beta. First, only Claude Enterprise organizations can use it. Second, every request must send `experimental-claude-tag-2026-10-21` in its beta header. The API changes and audits the settings of Claude Tag, which is Claude working as a teammate in Slack. Callers that use the SDK or the `ant` CLI don't set the header themselves, since both tools send it automatically.